The log of a translation agency's Slack maintenance tool shows a `503`, a retry, and then a different error. The developer isn't sure whether the second error is a failure.

The tool uses the Claude Tag API (beta, Claude Enterprise organizations only), where a `503` response doesn't say whether a change was stored. What follows depends on the request:

* **Channel setup:** The `503` has no error code, and the channel might already be set up.
* **Adding a credential or domain entry to a Claude Tag Bundle:** If the first request was stored, the resend returns `credential_already_exists` or `domain_already_exists`.
* **`DELETE`:** If the resend returns `404`, the resource is already gone.

Credentials need one more check after a `DELETE`. A credential gets another ID when a person replaces its secret in claude.ai, so he should first list the Bundle's credentials and look for the same name and hosts.